`effort` on `/v1/messages` adjusts the trade between a thorough Claude response and a token-efficient one, and it holds two data handling statuses. For HIPAA, the status is Eligible. For zero data retention, the status is also Eligible, but with restrictions that apply to Covered Models. The Covered Models caveat is attached to the zero data retention entry.